**Why Claude may skip a tool that you just added**

Suppose a developer adds a `get_weather` definition to the `tools` parameter of a Claude Messages API request and changes nothing else. Claude is now free to call it or to reply in plain text. Before the definition was added, the request provided no tools and Claude couldn't call any. Both situations come from the default of the `tool_choice` parameter, which is `none` for a request without tools and `auto` for a request that has them.